A sales trainer keeps a text file of presentation-review instructions and pastes it into the Claude sidebar every time he opens a slide deck. Skills, which give Claude specialized knowledge and workflows, make the pasting unnecessary: whatever skills he has enabled in his Claude settings are also available in the Microsoft 365 add-ins, namely Claude for Excel, PowerPoint, Word, and Outlook.

There are two ways to trigger one. He can describe the task naturally, and Claude recognizes when a skill applies and uses it automatically, with no separate invocation. Or he can type `/` in the add-in's sidebar to see the available skills and pick one himself, such as `/deck-check` or `/debug`. Once his review instructions exist as an enabled skill, either route works inside PowerPoint.